**A three-commit plan for removed request parameters in the `anthropic` Python SDK 1.x**

Splitting this part of a 0.x upgrade into small commits keeps each diff easy to review.

**Commit 1: drop sampling keywords.** Search for `temperature=`, `top_p=` and `top_k=`. On 1.x each one is a `TypeError` when given to `messages.create()`, `messages.stream()`, `messages.parse()`, the `beta.messages` versions of those methods, or `beta.messages.tool_runner()`. Delete them by default. Set aside for a separate decision any call that visibly depends on the value, pins a model that accepts it and sends API version `2023-06-01`.

**Commit 2: sort `output_format` by its value.** This argument requests structured output, and only some uses change.

```python
# Class name: no edit
client.messages.parse(..., output_format=Invoice)

# Dict literal: migrate
client.beta.messages.stream(..., output_format={"type": "json_schema", "schema": schema})
# becomes
client.beta.messages.stream(..., output_config={"format": {"type": "json_schema", "schema": schema}})
```

A blanket search and replace would damage the first call. Watch also for calls that pass `output_config` already: when one sets `effort` there, the schema joins that dict as its `"format"` key and `effort` remains beside it.

**Commit 3: retarget pass-through tests.** A pass-through test confirms that an application wrapper hands its options to the client. One written around `temperature` still has a job after commit 1, so give it a parameter that exists. In this example `build_request` is the project's own function:

```python
def test_options_pass_through():
    kwargs = build_request("hello", max_tokens=256)
    assert kwargs["max_tokens"] == 256
```

`stop_sequences`, `metadata` and `service_tier` are the other parameters that remain valid on Messages calls in 1.x and suit such an assertion.